**Finding which Claude models a Bedrock region offers**

A developer who wants to see the Claude models available on Bedrock in a particular region can ask the AWS CLI for them. For the `us-west-2` region, the request looks like this:

```bash
aws bedrock list-foundation-models --region=us-west-2 --by-provider anthropic --query "modelSummaries[*].modelId"
```

To check a different region, put its name after `--region=` instead. The command doing the work is `aws bedrock list-foundation-models`, as given in the evaluation of the Claude Cookbook guide to retrieval augmented generation (RAG) dated July 2, 2024.